**I keep copying numbers out of Excel and explaining them all over again to Claude in PowerPoint. Is there a way to avoid that?**

Yes. Claude can coordinate between its four Microsoft 365 add-ins: Claude for Excel, Claude for PowerPoint, Claude for Word, and Claude for Outlook. Within a single conversation it can read from one app and make changes in another, so you don't need to hop between apps and supply the background again each time. The capability is called cross-app mode. It needs a paid plan (Pro, Max, Team, or Enterprise), a direct sign-in with your Claude account, and the "Let Claude work across files" setting turned on in each add-in. The files involved must already be open.